**Q: My harness shortens old tool results in place to save tokens. Besides a cache miss, is there a downside on the Claude API?**

On models that run the preserved-thinking check, yes. That check ties each thinking block to the conversation that produced it. Rewriting an earlier message changes that conversation, so the model's earlier reasoning is invalidated along with the prompt cache. Edits to `system` or `tools` have the same double effect.

Because the edits that restart the cache are the same ones that invalidate thinking blocks, a single discipline covers both: hold `system` and `tools` fixed for the whole session, and only ever append to `messages`. Which models run the check changes with releases, so verify it for the model you use.